A director overseeing four product teams is tired of receiving plans in four different shapes. He wants to know what document he would get if each team drafted its plan with the same assistant.

The `/sprint-planning` skill in Anthropic's product-management plugin (repository anthropics/knowledge-work-plugins) follows one Markdown output template. It opens with the sprint name, the dates, the team size in engineers and a one-sentence sprint goal:

```markdown
## Sprint Plan: [Sprint Name]
**Dates:** [Start] — [End] | **Team:** [X] engineers
**Sprint Goal:** [One clear sentence about what success looks like]
```

After that header come sections for Capacity, Sprint Backlog, a line comparing planned capacity with sprint load, Risks, Definition of Done and Key Dates, in that order. Teams using the template would give him plans with the same layout.